**Q: I'm making up some fake alerts for my on-call agent in the Agent SDK workshop's freeform breakout. Should I label them high, medium and low?**

Use `info`, `warning` or `critical` instead, as those are the values for `severity`. Alerts go in `alerts.json`, one of three files for the `ops` tool category in the freeform breakout of Anthropic's Agent SDK workshop (anthropics/agent-sdk-workshop). The expected shape is a JSON array:

```json
[{"fired_at": "...", "service": "...", "severity": "info|warning|critical", "message": "..."}]
```

An alert has four fields: `fired_at`, `service`, `severity` and `message`. Choose one severity per alert rather than copying the piped string. Save the file in `02-breakouts/freeform/data`, next to `services.json` and `runbooks.json`.